Anthropic's standard retention policy governs Skill data from calls to `/v1/skills` and from `/v1/messages` requests that use `skills`. Zero data retention arrangements, abbreviated ZDR, do not cover either case. Both belong to Agent Skills, the Claude Platform feature that packages reusable instructions and scripts for Claude, whose ZDR status is listed as not eligible.